VideoDB is a plugin listed in the Claude marketplace for working with video. Its listing names these uses: video editing, transcripts, summaries, clips, highlights, Shorts and Reels, subtitles and video search. The listing also states where the generated content originates: answers, summaries and translations come from VideoDB's hosted AI models. A summary of a recording or a translated transcript obtained through the plugin is therefore the output of those hosted models.